**Q: So once I've pointed Terraform at one of my tunnel's CA certificates, what do I actually get back that I can use elsewhere in my config? I'm using the Anthropic provider.**

The `anthropic_beta_tunnel_certificate` data source in the Anthropic Terraform provider (public beta) exposes five read-only attributes, all of type String: `archived_at`, `created_at`, `expires_at`, `fingerprint` and `id`. The `id` attribute is the certificate's ID, in the form `tcrt_...`. Three of the others are timestamps covering when the certificate was archived, registered and set to expire, and `fingerprint` is a SHA-256 fingerprint of the certificate. Since all five are read-only, they are values you read from the data source rather than set.